**Design note: what to ask of a model gateway before you depend on it**

A team that puts a model gateway between self-hosted Claude Managed Agents and the model can avoid several known failures by settling four points with the gateway's owners.

*Request compatibility.* The gateway should meet the model gateway requirements for self-hosted Claude Managed Agents. If turns fail across the board and the gateway's log shows it refusing part of a request, meeting those requirements is the remedy.

*Streamed calls.* Ask whether the gateway accepts them. A refusal isn't a partial problem: while streaming is on, no turn succeeds. The options are to make the gateway accept streamed calls or, where that can't be done, to turn streaming off on the server.

*Buffering.* For a server whose replies stream, ask whether buffering can be disabled. Buffering means that the gateway holds a reply instead of forwarding it as it's produced, and it shows up as failures on long replies only. A reply held beyond `limits.stream_idle_timeout`, 5 minutes by default, sends the server into retries that end in a failed turn, and each attempt might be billed. Turning off buffering is the fix, with turning off streaming as the fallback.

*Read timeouts.* For a server that runs without streaming, the gateway and its proxies need read timeouts that match `limits.model_call_timeout`, whose default is 20 minutes. Raising them is the fix when only long replies fail in that mode.

A gateway that refuses streamed calls, or whose buffering can't be disabled, leads to running without streaming, so the timeout question matters most for those gateways.